Team and Enterprise plans kept Claude Haiku 4.5. Anthropic's October 29, 2026 removal of Haiku 4.5 from the model selector, the menu for choosing which Claude model answers, applied to the Free, Pro, and Max plans in chat, Claude Cowork, and Claude Design. It didn't affect Team or Enterprise plans, where Haiku 4.5 is still available.